**Q: Metadata limits when updating a memory store on Amazon Bedrock?**

There are three, all on the beta Update a Memory Store endpoint for Claude Managed Agents (`POST /anthropic/v1/memory_stores/{memory_store_id}`):

- The store can end up with no more than 16 key-value pairs.
- Each key runs from 1 to 64 characters.
- Each value tops out at 512 characters.

The count of 16 applies to the store's `metadata` after your changes are applied, not just to what you send. Because keys you omit are kept, existing pairs count toward the total. If a store already holds 16 pairs and you need a new one, remove an old key by setting it to `null`.